Under the "Inspect all connections" choice for a Claude Enterprise MCP tunnel, the images that need your TLS-intercepting forward proxy's certificate authority (CA) depend on how the install gets its certificates. With a setup token, add the CA to `tunnel-gateway` and to `tunnel-client`. With your own certificates and no setup token, add it to `tunnel-client` only. If the setup component created a running install's CA, build both even after revoking the token. Pick this choice only if you trust the forward proxy with both the setup token and the connect token.